Add a domain entry to a Claude Tag Bundle on Monday and edit it on Tuesday, and the Activity Feed ends up with two events, provided the organization's Compliance API was on both days. Monday's event shows the entry as it was added, and Tuesday's shows how the entry stood once the edit was made. The first has the type `ccr_agent_proxy_rule_created`, and the second is `ccr_agent_proxy_rule_updated`. Edits in claude.ai produce the same event types as edits through the Claude Tag API, a beta open only to Claude Enterprise organizations.